An on-call engineer for a ticketing website gets three reports from the shared-browsing tool in one shift, showing the codes 1013, 2001 and 9999. She needs a quick way to sort them before reading any logs.

The number itself gives the category. According to the `zoom-cobrowse-sdk` skill in the partner-built Zoom plugin (anthropics/knowledge-work-plugins), Zoom Cobrowse SDK error codes fall into three groups:

- 1001-1017 are session errors.
- 2001 is a token error.
- 9999 is a service error.

Her first report is therefore a session error. Code 1013 is `SESSION_AGENT_COUNT_LIMIT`, tied to the limit of 5 agents per session. The second report concerns a token, and the third concerns the service. The skill keeps the complete list in `references/error-codes.md` and offers lookup and solutions in `troubleshooting/error-codes.md`.